**The `anthropic-version` header on Get Current Organization**

`anthropic-version` is the one header listed for the Claude API's Get Current Organization endpoint, `GET /v1/organizations/me`. Its value is a string, and the header is optional on this endpoint, which returns information about the organization associated with the authenticated API key. When the header is included in a curl command, it can be written as follows:

```bash
-H 'anthropic-version: 2026-10-21'
```